**Image downscaling and code execution for file-heavy prompts**

Downscaling reduces an image to the size that the task actually needs, and it is the Claude API cost lever for pictures in context. Tables and PDFs get a different treatment: the Files API combined with code execution, which works on the file in a sandbox. That second route has an exception. When the task involves nothing to extract or compute, the sandbox only adds tokens, so code execution should be left out.